**Decision guide: which latency lever to try on the Claude API**

Six groups of levers are available for making a Claude-powered agent faster. Start from what you observe in your own agent.

**Each call carries a large input.** Use input token management. Send fewer tokens per call first. Then apply prompt caching, so that the same prefix is not reprocessed every time, and pre-warm the cache. Message threads let you avoid resending the conversation.

**The agent loop has many steps or waits.** Work on loop efficiency. Run compaction in the background so that no turn has to wait on it, give independent pieces of work to subagents, and cut the number of round trips.

**Answers run longer than you need.** Manage output tokens, either by prompting for shorter answers or by using structured outputs.

**The request settings have never been tuned.** Look at model, effort, and thinking. Fast mode speeds up output; the November 2026 Claude latency cookbook enables it through a beta, and among the three models that it compares, on Opus 5.5 only. Effort can be adjusted per request or per turn. You can also pick a different model and decide whether it thinks.

**A few tasks take far longer than the rest.** Limit the longest task. The bound on the slowest tasks can be enforced by your own code or by the Claude API.

**People are watching a blank screen.** Turn to user experience design. Streaming the output and showing loading states shorten the perceived wait while the model is working.